# The 2026 State of AI Agents Report: Origins and Headline Findings

On December 9, 2025, Anthropic published "How enterprises are building AI agents in 2026," an article summarizing its 2026 State of AI Agents Report. The report rests on a survey conducted in partnership with the research firm Material. More than 500 technical leaders, drawn from a range of industries and company sizes, were asked how their organizations were deploying AI agents and where they saw opportunity ahead.

Anthropic read one clear pattern in the results: organizations were moving away from simple task automation and toward complex, multi-step workflows that span teams and business functions.

Two sets of figures support that reading. The first describes deployment at the time of the survey. More than half of organizations, 57%, deployed agents for multi-stage workflows, with 16% running cross-functional processes, meaning processes that extend across multiple teams. The second describes intentions for 2026. In that year, 81% of organizations planned to take on more complex use cases, including 39% developing agents for multi-step processes and 29% deploying agents for cross-functional projects.

The survey also covered payoff, and the article introduced this result with the words "perhaps most notably." Among the organizations surveyed, 80% reported that their investments in AI agents were already delivering measurable economic returns. This figure is what organizations reported about their own investments, and it refers to returns already being realized, whereas the 81%, 39% and 29% figures describe plans.